# Decision guide: exec form or shell form for a Claude Code command hook

A command hook (`type: "command"`) in Claude Code always needs a `command` field. The optional `args` list decides how that command is launched.

**Set `args` when the hook references a path placeholder.** This selects exec form. Claude Code looks up `command` as an executable on `PATH` and spawns it directly, with no shell in between. Each element of `args` arrives as one argument exactly as written, and placeholders such as `${CLAUDE_PLUGIN_ROOT}` are filled in as plain strings, so nothing needs quoting:

```json
{
  "type": "command",
  "command": "node",
  "args": ["${CLAUDE_PLUGIN_ROOT}/scripts/format.js", "--fix"]
}
```

**Leave `args` out when you need pipes or `&&`,** or when neither concern applies. This selects shell form. The string goes to `sh -c` on macOS and Linux, to Git Bash on Windows, or to PowerShell if Git Bash is missing. The shell tokenizes it, expands variables and interprets pipes, `&&`, redirects and globs. The same plugin script then needs quotes to survive spaces or special characters in its path:

```json
{
  "type": "command",
  "command": "node \"${CLAUDE_PLUGIN_ROOT}\"/scripts/format.js --fix"
}
```

**Add `shell` when the choice of shell matters.** `"bash"` means Git Bash on Windows and `sh` on macOS and Linux, while `"powershell"` means PowerShell. The default is `"bash"`, except on Windows without Git Bash, where it is `"powershell"`. Hooks spawn PowerShell directly, so `CLAUDE_CODE_USE_POWERSHELL_TOOL` isn't needed. Claude Code ignores `shell` once `args` is present.